# Worked example: a staged rollout from Claude Fable 5.1 to Claude Fable 5.2

A team runs a Messages API agent on the Claude API with `claude-fable-5-1`. It uses the advisor tool (beta), an MCP connector server whose tool list isn't pinned, and the computer use tool `computer_20251124`.

**Stage 1: advisor only.** The executor, the model that consults the advisor, stays on Claude Fable 5.1. In new conversations the advisor's `model` becomes `claude-fable-5-2`, which all executor models accept. The team revisits its code that reads advice text, because this advisor's advice comes back encrypted.

**Stage 2: testing.** Claude Fable 5.2's prefix check rejects thinking blocks sent back after edits to `system`, `tools`, or earlier messages. The team runs the prefix check failure test on Claude Fable 5.1, then repeats it on `claude-fable-5-2`. The repeat matters because a shifting MCP tool list counts as an edit for Claude Fable 5.2 blocks, though not for Claude Fable 5.1 or Claude Opus 5.5 blocks.

**Stage 3: computer use.** Outside Amazon Bedrock, Claude Fable 5.2 answers `computer_20251124` with a 400 error. The team adopts `computer_toolset_20260801` without a beta header, `name`, or display dimensions, and adapts its agent loop.

**Stage 4: switch and rollback.** Claude Fable 5.2 can read Claude Fable 5.1's thinking blocks, but the reverse doesn't hold. On a rollback, the API drops the unreadable blocks, the request succeeds, and those input tokens go unbilled, although the next turn can be slower and costlier. The team sends the `thinking-binding-controls-2026-08-01` beta header and watches `input_transformations` for `reason: "model_binding_mismatch"`.